**Deployed with Kustomize and the step lists only Helm and Docker Compose**

An operator renewing a self-issued server certificate on a Claude Enterprise MCP tunnel may reach a step that says nothing about Kustomize. The same gap can appear for any `kubectl apply` deployment and for Argo CD. Where the tool does have its own instructions, use those. Everywhere else, the rule for these installs is to do what the Helm instructions say, such as updating the `tunnel-tls` Secret with the new files.